Faced with a list of plugins in Anthropic's anthropics/financial-services repository, a first-year analyst named Kofi asks which one to install before anything else. He builds valuation models and checks decks, and may move to a deal team later.

He should start with financial-analysis, the core vertical plugin of Claude for Financial Services. Vertical plugins are bundles of skills, slash commands and data connectors organized by area of financial services. The core one comes first because it carries the shared modeling skills (comps, DCF, LBO, 3-statement, deck QC and Excel audit) and all the data connectors.

```bash
claude plugin marketplace add anthropics/financial-services
claude plugin install financial-analysis@claude-for-financial-services
```

After that, Kofi adds further verticals for the workflows he needs. If he joins the deal team, he can run `claude plugin install investment-banking@claude-for-financial-services`.